The administrator role on a self-hosted Claude Managed Agents server covers reading, pausing, and archiving any scheduled deployment, the object that runs an agent at set times, no matter who created it. Three other actions fall outside that reach: updating the deployment, unpausing it, and running it manually. Those belong to the deployment's creator alone.